**Extended thinking in Claude**

Extended thinking is a Claude feature that lets the model reason step by step before it produces a final response. With the feature enabled, Claude first generates internal reasoning tokens, often called a chain of thought, and delivers its answer after that. It exists for tasks that need more than a quick reply. On Claude Opus 5, called through Claude Platform's API, thinking is adaptive and on by default.